**Can I unpause everyone's scheduled deployments myself?**

*Post-restore question. I paused scheduled deployments and disabled idle cleanup before rolling back self-hosted Claude Managed Agents. The test session passed and clients are back. Do I flip both back right away?*

Handle the two separately, and neither as a blanket switch. For idle cleanup, which you turned off while preparing the restore, check when it's safe to turn it back on, and re-enable it then. For the scheduled deployments that you paused, go to the people who created them and ask them to unpause the ones that they still want. Both tasks are part of returning the restored deployment to service, after you've confirmed that an agent can run a command in a session.